"If someone learns a role's name, can they use it?" asks the founder of a ski-resort booking app whose concierge runs on Claude.

A name is not enough. The Terraform file for a customer-held Amazon S3 bucket with Enterprise Frontier Safeguards (EFS) gives each of the five retained-data roles a trust policy. Its statement `AnthropicRolesAssumeWithExternalIdAndPurpose` allows `sts:AssumeRole` only when all four conditions hold:

- `aws:PrincipalOrgID` is Anthropic's AWS organization.
- `aws:PrincipalArn` matches `anthropic-storage-broker-*` in Anthropic's AWS account.
- `sts:ExternalId` equals the bucket's external ID: `anthropic-efs:` plus the organization id, followed by a colon and the user profile ID when one is set.
- `sts:SourceIdentity` is listed for that role, such as `anthropic-efs-read` for `read`.

A second statement, `AnthropicRolesNameTheirPurpose`, permits `sts:SetSourceIdentity`. It repeats the organization, caller and source identity conditions but has no external ID condition.